**Q: Which techniques does the Claude Fable 5 field guide list, and when does each apply?**

The claude.com article "A field guide to Claude Fable 5" (July 6, 2026) groups its author's patterns for uncovering unknowns, the gaps between what Claude is given and the real constraints of the work, into three phases:

- **Pre-implementation:** blind spot pass, brainstorms and prototypes, interviews, references, and an implementation plan.
- **During implementation:** implementation notes.
- **Post-implementation:** pitches and explainers, and quizzes.

Five of the listed patterns come before implementation, one runs alongside it, and the remaining ones follow it. The author introduces them as "some of the patterns I use."